The Kepler plugin for Claude answers questions about the financials of public companies and backs its answers with citations. Its marketplace listing names three kinds of material that the answers come from: SEC filings, earnings transcripts and market data. Users reach this service by connecting their Kepler account to Claude through the plugin.